A programmer volunteering for a community garden wants members to tell a chat assistant things like "nudge me in ten days to water the seedlings." She isn't sure how to break that request into pieces that Claude can handle reliably.

The Claude Academy course on Claude with Google Cloud's Vertex AI builds this kind of reminder example using tool functions, which are Python functions that Claude can call. It implements three tools, each answering a specific need:

1. **Get the current date and time**, because Claude needs to know the current date and time.
2. **Add a duration to a date**, because Claude isn't perfect at date-time addition.
3. **Set a reminder**, because the application needs a way to set one.

For the seedling request, those tools cover finding today's date, adding ten days, and creating the reminder. The course implements the date/time tool first.